A team may want its own script to run ahead of each Bash tool call that Claude Code makes, with the power to block it. The script lives in the repository, for instance at `.claude/hooks/block-rm.sh`, and the committed `.claude/settings.json` refers to it through `${CLAUDE_PROJECT_DIR}`. The mechanism is a hook of type `command`, registered under `PreToolUse` and matched to `Bash`:

```json
{
  "hooks": {
    "PreToolUse": [
      { "matcher": "Bash", "hooks": [ { "type": "command", "command": "\"${CLAUDE_PROJECT_DIR}\"/.claude/hooks/block-rm.sh" } ] }
    ]
  }
}
```